Jonas spends five minutes writing detailed migration instructions in Claude Code, then hits `Ctrl+C` out of habit. Nothing was running, so that first press cleared the prompt input, and his text vanished. He is about to retype it from memory.

Claude Code can bring back a cleared draft. Right after clearing it, while the prompt is still empty, he presses `Up` once and the draft returns. This requires Claude Code v2.1.288 or later.

Two details matter in that moment. The single `Up` press applies while the prompt is still empty, so he should press it before typing anything new. He should also avoid pressing `Ctrl+C` again, because with nothing running a second press exits Claude Code.